A maintainer has just written a new skill for the TRES Finance plugin for Claude Code and asks what else in the plugin needs editing so that feedback about it can be tied to the right name. One place is the feedback skill, `tres-request-skill-update`. Its Step 2 asks Claude to identify which skill a piece of feedback concerns, and it carries a "Known skills" table that pairs each skill name with a short description.

The table lists 17 TRES plugin skills, including `tres-request-skill-update` itself, described as "This feedback skill". Beneath it is a maintainer note: "update this table when new skills are added to the plugin." The maintainer should therefore add a row with the new skill's name and description.